Where does the deployment ID go when reading a deployment's run history in Claude Managed Agents (beta)? It goes in the query string. Records of trigger attempts are read from their own top-level path, so the `depl_` ID is passed as the `deployment_id` parameter in `GET /v1/deployment_runs?deployment_id=...`, which is ListDeploymentRuns. A single record is addressed by its run ID instead, through `GET /v1/deployment_runs/{deployment_run_id}`, which is GetDeploymentRun. The Python SDK methods are `client.beta.deployment_runs.list` and `retrieve`; TypeScript spells the resource `deploymentRuns`.